**Worked Example: Probe SDK Checks from Rollout to Help Ticket**

Consider a hypothetical team building an app on Zoom's Meeting SDK. The team combines three scenarios for the Zoom Probe SDK, Zoom's diagnostics SDK, taken from the probe-sdk skill of the partner-built Zoom plugin in Anthropic's knowledge-work-plugins GitHub repository.

**Certifying devices.** The team begins with "Managed Device Certification." Automated Probe checks run across the team's approved browser/device matrix. The pass/fail score and the feature support profile are persisted, and that certification output guides the team's endpoint policy and rollout.

**Gating the join.** Next comes the "Meeting Pre-Join Readiness Gate." The app runs Probe diagnostics before it displays the Meeting SDK join button. One user has no media permissions, which the skill classes as a severe failure, so the app blocks the join. A fatal network score would be blocked in the same way. A second user hits a recoverable failure, so the app shows guidance along with a retry path.

**Handing off to support.** Suppose the second user later contacts the helpdesk. "Support/Triage Diagnostic Capture" applies at this point. The final diagnostic report from Probe is collected for the helpdesk workflow and attached to the support ticket, which is meant to cut the time spent reproducing the problem. The report is also compared against a known-good baseline for the user's browser/OS cohort.

In this example, Probe output ends up in three places: a persisted certification result, a join decision in the app, and an attachment on a support ticket.